A seventh-grade math teacher's school uses a textbook series from a smaller publisher. She names it in her lesson request and wonders whether Claude will imitate the program's special vocabulary.

Anthropic's `k12-lesson-plan-creation` skill tells Claude not to when the program is one that the skill's subject file doesn't cover. In that skill, curriculum and subject map one to one: Illustrative Mathematics goes with math, and OpenSciEd goes with science. Each subject file carries its curriculum's structures and language inline, so a teacher who names or implies one of those programs is handled by the file's curriculum branch. For a curriculum that the file doesn't cover, Claude is directed to follow the file's "no curriculum named" path and not fake curriculum-specific terminology. If her series isn't covered, her lesson takes that general path.